**An anonymous `AsyncStreamResponse.Handler`, method by method**

`AsyncStreamResponse.Handler` in the Anthropic Java SDK is passed to `subscribe()` when an asynchronous Claude API stream needs error or completion handling. `onNext` receives each `RawMessageStreamEvent` chunk. `onComplete` receives an `Optional<Throwable>`: a present value is the error, available through `error.get()`, and an empty one means that the chunks ended without failure. `params` below is a `MessageCreateParams`.

```java
client.async().messages().createStreaming(params).subscribe(new AsyncStreamResponse.Handler<>() {
    @Override
    public void onNext(RawMessageStreamEvent chunk) {
        IO.println(chunk);
    }

    @Override
    public void onComplete(Optional<Throwable> error) {
        if (error.isPresent()) {
            throw new RuntimeException(error.get());
        } else {
            IO.println("No more chunks!");
        }
    }
});
```